Older data doesn't switch over to your key when a customer-managed encryption key (CMEK) is attached on Claude Platform on AWS. It continues under Anthropic's key, which is why creating a fresh workspace for the setup is recommended. Whichever workspace you pick has to meet two requirements: it has no key attached yet, and it is not the Default Workspace.